demand-draft, part of the Litigation Legal plugin in the Claude marketplace, drafts a demand letter from a completed intake. The drafting is gated on what the listing calls a "privilege / FRE 408 / waiver / admission checklist." The tool provides a .docx output, a post-send checklist, and an offer to create a matter.